A Claude API key, the credential for calling the Claude API, is meant to stay confidential in the same way as a personal password. Its owner should never share it. Another person who needs access to the Claude API should obtain a key of their own. The key also doesn't belong in public discussions, emails or support tickets, and that rule holds even for messages exchanged between the user and Anthropic.